Claude Models on Google Cloud (Anthropic managed) and Claude Models on Google Cloud (Google managed) both let all Claude models read images, a feature called vision, but on different terms. The Anthropic managed offering has vision in the Messages API and in Claude Managed Agents, with no base64-only note attached. The Google managed offering lists vision for the Messages API alone, accepts only base64-encoded image sources, and applies a request size limit lower than the Claude API's.